The earnings-preview skill from Anthropic's anthropics/financial-services repository has Claude build a "what to watch" framework specific to the company about to report. Its financial part has five items. Revenue is compared with consensus, both in total and by segment. Earnings per share (EPS) is compared with consensus. Gross, operating and net margins are checked for whether they are expanding or contracting. Free cash flow is included, and forward guidance is set against consensus. This work happens in Step 2, Key Metrics Framework.